tumblr-blog-post-brief is a planning skill included in the "Tumblr Posts Skills - Automations.app" plugin, which is listed in the Claude marketplace on claude.com. As the listing describes it, the skill plans a Tumblr-specific post around one audience, creative purpose, blog identity, format, community context and evidence. It belongs to a set of 14 Agent Skills for Tumblr work.